# Filesystem isolation in the Claude Code sandbox

Claude Code's sandbox isolates Bash commands from your filesystem and network on macOS, Linux and WSL2. The filesystem half is configured under `sandbox.filesystem`, which controls the paths that sandboxed commands can read and write.

Four keys cover the basic rules. `sandbox.filesystem.allowWrite` adds paths that sandboxed commands can write to, and `sandbox.filesystem.denyWrite` blocks writes to specific paths. `sandbox.filesystem.denyRead` blocks reads of specific paths. `sandbox.filesystem.ask` lists paths to approve before sandboxed commands use them.

A fifth key, `sandbox.filesystem.allowRead`, carves out exceptions. It re-opens reading inside a region that `denyRead` blocks or that is hidden by default, so one subfolder of a denied directory can become readable again.

All five keys can go in any settings file: user (`~/.claude/settings.json`), project (`.claude/settings.json`), local (`.claude/settings.local.json`) or managed, meaning the settings your organization deploys. An organization that wants to decide the read exceptions itself has `sandbox.filesystem.allowManagedReadPathsOnly`, a key that goes only in managed settings and causes `allowRead` entries to be honored only when they come from there.

Some commands are expected to probe paths they cannot use. `sandbox.ignoreViolations`, which is accepted in any settings file, silences the violation reports for those paths.

The broadest switch is `sandbox.filesystem.disabled`. It turns filesystem isolation off and keeps network isolation in place. Its scope is narrower than that of the path rules: user or managed settings only, so neither the project file nor the local file is a place for it.